**Q: My review-reply app uses Claude, and it just apologized to a customer who left a glowing review. All my examples are well-written replies to complaints. Why did this happen?**

Your examples cover only one kind of message. If every example in a prompt answers a complaint, Claude might apologize to a happy customer, because the apology is something that all the examples share.

Choose examples with different kinds of messages, like the ones Claude will answer in your Claude Platform app. For customer reviews, that could be a complaint, a compliment, and a question, each paired with the reply you'd want. Keep the format and tone the same across them.